The co-browsing architecture in the Zoom plugin's customer support guide (anthropics/knowledge-work-plugins) is made of three parts. In the customer browser, the customer views the form or page, shares a PIN and gets assistance. On the other side, the support agent views the customer, provides guidance and draws annotations, and these two sides stay in sync. Both connect to the third part, labelled "Your Auth Server", which the developer runs. That server generates JWTs (JSON Web Tokens), logs sessions and tracks agents.